The model selector in Claude Enterprise lets users choose which model handles a task. Anthropic's guidance is that Sonnet handles most everyday tasks well, while Opus suits complex, multi-step work such as coding. The organization sets a default model for new conversations, but users can still pick a different one, ideally at the start of a task. Unless the admin has turned on Always start with the default model, the selector remembers the user's last choice, so it is worth checking before beginning.